**Confirming model support before relying on mid-session system context**

Planning an agent that will receive new system-level guidance partway through its work? In Claude Managed Agents (beta), that depends on the model, because only some models accept the `system.message` event. The documentation's "Availability of mid-conversation system messages" has a Managed Agents row that lists support. Send the event to an agent whose primary model is unsupported, and the API rejects it with the validation error `model_does_not_support_mid_conversation_system`.